Months after launching a daily trivia-question generator, a pub-quiz app's developer notices that the transcripts from its very first runs are still there. He had assumed that each one vanished when the job finished.

The generator is a scheduled deployment in Claude Managed Agents (beta, header `managed-agents-2026-04-01`), and each successful run creates a session. Sessions are stateful resources, and their transcripts persist until the developer deletes them. Clearing out the old quiz transcripts is his task.

The platform's retention status is consistent with this. Managed Agents, scheduled deployments included, is not eligible for zero data retention (ZDR). There is one exception: self-hosted Managed Agents under Legacy ZDR. Outside that case, a recurring job like the trivia generator adds a lasting transcript with each session it starts.